The owner of a three-person design studio watches her Apollo.io credits closely. She likes the idea of loading leads automatically, but fears that one careless command could spend credits before she notices.

The `sequence-load` skill in the Apollo plugin for Claude Code and Cowork places a checkpoint ahead of that spending. After it shows a preview table of matching people, and before it enriches any of them, the skill tells Claude to ask:

"Add these [N] contacts to [Sequence Name]? This will consume [N] Apollo credits for enrichment."

Claude is then to wait for her confirmation before proceeding. Enrichment is the lookup of each lead's contact details, and the question states its cost using the same N as the number of contacts. For a preview of 10 people, she would be told that 10 credits will be consumed, and enrichment begins only once she agrees.